A Python function meant to be called by Claude should make its purpose obvious, reject bad arguments, and explain clearly what went wrong when it rejects them. Those three goals correspond to the three recommended practices for tool functions in Claude API applications: descriptive names, input validation and meaningful error messages. A tool function here means a plain Python function that runs when Claude decides it needs extra information to help a user.